**Should I send `x-api-key` too, just to be safe?**

*Porting Anthropic's token-based curl call for the Messages API into my own HTTP client. I figured the bearer token is extra and the key header is still expected alongside it. What's the actual header list?*

Anthropic's example sets three headers, and `x-api-key` is not among them. That header is only for API keys, and this request authenticates with the `ant` CLI's access token from `ant auth login`:

```bash
-H "Authorization: Bearer $(ant auth print-credentials --access-token)" \
-H "anthropic-version: 2026-10-21" \
-H "content-type: application/json"
```

The first line carries the token as a bearer credential. The second sets `anthropic-version` to `2026-10-21`, and the third declares the body as JSON. The request goes to `https://api.anthropic.com/v1/messages`.